**Q: Do I have to keep checking the website for new versions of the Blender add-on that Claude uses?**

There's no need to watch the website. Blender tells you in its status bar when updates are available for the add-on behind Claude's Blender connector. This is the add-on you install by dragging the link from the Blender MCP Server page into the Blender window twice, first to add the lab extension repository and then to install. It lets Blender communicate with the Blender connector in Claude Desktop, so a glance at Blender's status bar is how you learn that a newer version is out.